A marketing report generator built on the Claude Messages API appends every response to its history automatically. It uses async tools for a slow `export_campaign_data` job, answering with `status: "running"` first and sending the data later. One day a long response is cut off with `stop_reason` set to `max_tokens`, and it contains a `server_tool_use` block that has no result. The developer asks how to continue.

That response should be left out of `messages`. When a `server_tool_use` or `mcp_tool_use` call is unfinished, meaning that no later block in the response has its `id` as `tool_use_id`, only two stop reasons lead to sending the response back: `pause_turn` and `tool_use`. Any other value, such as `max_tokens`, calls for dropping it, so the loop needs this check before it appends. With prompt caching, a late result after an omitted response can invalidate the cache from the previous result on.